# Design note: waiting for a human reviewer in Claude Managed Agents

**Problem.** Our agent has a custom tool named `escalate`. A custom tool is one that our application answers, and this one needs a person's decision before the agent continues.

**Option rejected: streaming.** A single process can stream session events and answer `escalate` inline, which is handy during development. In production it keeps an HTTP connection open for as long as the reviewer takes, so it does not scale, and a process restart breaks it.

**Option chosen: a webhook on `session.status_idled`.** The session stays idle until our server replies, and we hold no long-lived connection. Setup is a one-time step in the Console under Settings → Webhooks. The Console displays a `whsec_...` signing secret a single time, at creation, so it goes straight into the secrets manager.

**What idle means.** The event has two causes: the agent finished, or it is waiting on a tool result. The handler tells them apart by calling `client.beta.sessions.events.list(session_id=...)` in the Python SDK and looking for an `agent.custom_tool_use` event named `escalate` that has no result. Any such call is queued for review. When there is none, the run is finalized.

**Returning the decision.** The review UI calls this function, where `client` is an `Anthropic()` instance:

```python
import json

def submit_review(session_id, custom_tool_use_id, decision):
    client.beta.sessions.events.send(
        session_id=session_id,
        events=[{
            "type": "user.custom_tool_result",
            "custom_tool_use_id": custom_tool_use_id,
            "content": [{"type": "text",
                         "text": json.dumps({"human_decision": decision})}],
        }],
    )
```

The streaming prototype answers the agent with this same call. Moving to webhooks changes only how the server finds out that a decision is needed.